A regional sales head has a bar chart for four regions. The bars show market share, while the growth rates sit in the legend text, so his best point is hidden: the smallest region is growing fastest.

Claude for PowerPoint can replace the chart once he describes the problem and what the audience should see. A prompt like this works: "This chart is trying to show two things at once, market share and growth rate. Replace it with a visualization that makes both dimensions clear. I want the audience to immediately see which regions are large today versus which are growing fastest." Given that request on a regional landscape slide, Claude swapped the bar chart for a clustered horizontal bar chart with proportionally scaled bars, showing both dimensions without legend reading. The replacement is native and editable in PowerPoint.